Connector settings in claude.ai are where a member of your organization begins testing a Claude Enterprise MCP tunnel end to end. There the member locates the custom connector that an Owner added for the tunneled MCP server and clicks **Connect**, which signs them in. Next, the member asks Claude to use one of the connector's tools. That tool call is the request the engineer then looks for in the log of `mcp-proxy`, the tunnel stack's proxy.